Testers of a QA agent for a web dashboard tire of approving the same script on the same page. A blanket "always allow" button would let different scripts through.

The beta browser toolset in Anthropic's Python and TypeScript SDKs calls a `confirm` function before each call, and that function can remember approvals narrowly:

```python
import json
from urllib.parse import urlsplit

GATED = {"javascript_exec", "file_upload"}

def make_confirm():
    granted = set()

    def confirm(context):
        name = context.member
        if name not in GATED:
            return True
        detail = json.dumps(context.input.to_dict(), ensure_ascii=True, indent=2)
        page = context.tab_url
        where = json.dumps(page, ensure_ascii=True) if page else "a tab with no URL"
        question = f"Allow {name} on {where}?\n{detail}"
        if page is None or urlsplit(page).scheme not in ("http", "https"):
            return ask_user(question)
        key = (name, page, detail)
        if key not in granted and ask_user(question):
            granted.add(key)
        return key in granted

    return confirm
```

Other actions pass automatically. Each approval covers one exact input on one page. A tab with no URL, or without an `http` or `https` scheme, has no web origin, so your `ask_user` function is asked every time.